When Claude needs its user, it can ring or text that person's iPhone or Android phone, and the spoken or typed answer comes back into the session. One prerequisite applies: the user needs the /call-me app. The plugin that provides this phone link appears in the Claude marketplace under the name /call Me.